The social-content-engine skill in Anthropic's Small Business plugin lists three checks to make before staging a social post, and the third concerns the caption. The text that gets staged must be the approved caption. A later edit that skipped the skill's Checkpoint 3 does not qualify, so Claude is not to stage that edited text in place of the approved one.